A limited partner (LP) that already holds a private capital portfolio may want a forecast of its cashflows at the level of the LP. In the Chronograph LP plugin for Claude, that forecast is produced with a Takahashi-Alexander style model, using data from the Chronograph MCP. The component that does this for existing portfolios is named `chronograph-cashflow-forecast`.